Rafael tracks his streaming and software bills with the Claude Agent SDK email agent demo. He has written three storage helpers, one for code that reacts to billing mail, one for manual edits and one for his display widget, and they have drifted apart.

The demo's proposed UI State and Components Specification (undated, with an unchecked checklist) would replace them with one interface. UI state is persistent data identified by a state ID, and `ActionContext`, `ListenerContext` and `ComponentContext` all get the same TypeScript object for it:

```typescript
uiState: {
  get<T>(stateId: string): Promise<T | null>;
  set<T>(stateId: string, data: T): Promise<void>;
};
```

`get` reads state and `set` writes it. Because `get` can resolve to `null`, Rafael's code has to handle that case:

```typescript
async function resave(context: ListenerContext) {
  const state = await context.uiState.get<SubscriptionManagerState>("subscription_manager");
  if (state === null) return;
  await context.uiState.set("subscription_manager", state);
}
```